The beta header mechanism on Claude Platform gives developers two kinds of early access: to experimental features and to new model capabilities. In both cases the functionality is usable before it joins the standard API. Agent configurations in Claude Managed Agents, which store an agent as a reusable and versioned resource, are a working example, since they are in beta and require the header `managed-agents-2026-04-01`.